**Q: Our team uses Claude through Microsoft Foundry and writes services in Go. Last I checked, the Anthropic Go SDK had no client for Foundry. Is that still true?**

No, that changed on 2026-09-18. Version 1.74.0 of anthropic-sdk-go added a client for Claude on Microsoft Foundry, so a project on 1.74.0 or later has one available in the SDK.

The same release included an unrelated change to the SDK's environments support. From 1.74.0, `HandleItem` could continue a lease that another process had already started, which is relevant if one of your processes begins a lease and a different one needs to carry it on.